Parish registers run long, and a genealogy site's research agent pulls whole transcriptions from an archive's tool server. The developer is about to write a wrapper that counts tokens in each reply and saves big ones to disk.

Claude Managed Agents does that job with no configuration. When a tool returns more than 100,000 characters, the output is automatically written to a file in the session's sandbox, and the agent receives a truncated preview plus the file's path. The threshold is a character count. It corresponds to roughly 25,000 tokens, but tokens are not what is measured, so a 120,000-character register is offloaded and an 80,000-character one is not.

The rule covers tools from MCP (Model Context Protocol) servers like the archive's, as well as built-in agent tools such as `bash` and `web_fetch`. The agent can `read` the file for the full text.